Every release checklist at a ticket-booking startup includes the same two manual steps: list the agents, then copy the top ID with the mouse into another command to see that agent's versions. A developer wants one script to do both.

With the `ant` CLI, the output of a list command can be captured and handed to a second command:

```bash
FIRST_AGENT=$(ant beta:agents list --transform id --raw-output | head -1)

ant beta:agents:versions list --agent-id "$FIRST_AGENT" --format jsonl
```

In the first line, `--transform id --raw-output` makes the list of Claude Managed Agents agents come out as bare IDs, one per line, and `head -1` keeps the first. The shell variable then fills `--agent-id` in the second command, which lists that agent's versions in `jsonl` format.